**The `tool.call` hook for a Claude Code mod's own tool**

`tool.call` is the hook in which a Claude Code mod answers Claude's calls to a tool it registered. The tool's arguments arrive as fields of the event `e`, so an argument named `id` is `e.id`. The hook returns `{ result: ... }`, and Claude reads that value as the tool's result. A result should come back on failure as well, so that Claude learns the lookup failed. This JavaScript hook, for the `ticket` tool of the plugin `my-mod`, covers both outcomes:

```javascript
on('tool.call', { tool: 'mcp__my-mod__ticket' }, async ($, e) => {
  const response = await $.http.fetch('https://tickets.example.com/api/' + encodeURIComponent(e.id))
  return { result: response.ok ? response.text : 'Lookup failed with status ' + response.status }
})
```